**No file moves and no error appears: check the environment**

A silent failure, where Claude Code neither uploads to nor downloads from your connector's tool and displays nothing wrong, can come from the session's environment. A single variable out of three is enough to turn off the experimental file transfer feature for that session, so clearing only one may not fix it. Make sure none of these is set: `CLAUDE_CODE_DISABLE_NONESSENTIAL_TRAFFIC`, `DISABLE_TELEMETRY`, and `DO_NOT_TRACK`.